**Q: How far off can a top-10 QuickBooks aging call really be? I'd have guessed the ten biggest customers cover nearly everything.**

In the measurement reported in the QuickBooks report traps file of Anthropic's Small Business plugin, the gap was 30%. Both calls ran on the same ledger on the same day:

| Call | `summary.totalReceivables` | Customers | 91+ bucket |
|---|---|---|---|
| `top_n = 10` | USD 25,907.38 | 10 | USD 0 |
| no `top_n` | USD 37,054.65 | 20 | USD 467.00 |

Besides understating receivables, the `top_n = 10` call showed the bucket for debts 91 or more days old as empty. The file notes that the one genuinely bad debt on the book, the customer the skill exists to surface, disappeared silently.